**Q: Checking my reading of the Zoom plugin's webinar engagement example: attendance is measured against registrations, but Q&A and poll participation against attendees?**

That reading is right. `calculateEngagementScore`, in the usage-reporting guide of the partner-built Zoom plugin in Anthropic's `knowledge-work-plugins` repository, counts registrations as participants plus absentees and divides attendees by that figure. Q&A and poll participation are unique participating emails divided by attendees. All three rates are percentages to one decimal place, and total questions and average attendance duration are reported too.

```javascript
const registeredCount = participants.length + absentees.length;
const attendedCount = participants.length;
const participatedInQA = new Set(qa.map(q => q.email)).size;
const participatedInPolls = new Set(polls.flatMap(p => p.email)).size;

return {
  attendanceRate: (attendedCount / registeredCount * 100).toFixed(1),
  qaParticipation: (participatedInQA / attendedCount * 100).toFixed(1),
  pollParticipation: (participatedInPolls / attendedCount * 100).toFixed(1),
  totalQuestions: qa.length,
  averageAttendanceDuration: average(participants.map(p => p.duration))
};
```